Fatima's logistics dashboard is stuck on a TypeScript version older than 5.2. The sample she copied closes its Claude session through `await using`, the automatic resource cleanup feature that needs TypeScript 5.2+. Her project depends on TypeScript Agent SDK 0.2.x and its V2 session API.

Manual cleanup is the answer for older TypeScript versions and for compatibility problems. She declares the session with a plain `const` and ends it herself with `session.close()` when the work is done:

```typescript
import { unstable_v2_createSession } from "@anthropic-ai/claude-agent-sdk";

const session = unstable_v2_createSession({
  model: "claude-opus-4-7"
});
// ... use the session ...
session.close();
```

As written, the code sends nothing and so produces no output; her `send()` and `stream()` calls go where the comment is. The V2 session API is no longer supported, and Agent SDK 0.3.142 removes `unstable_v2_createSession`.